Tomasz runs IT for an architecture firm that uses Claude Desktop 3P. He shortened the list of models for the interns group, yet one intern still sees a different list. That intern is also in the visualization group, which reaches Claude through its own provider connection.

In the Enterprise Admin Console, per-group settings are called permission policies, and model settings depend on where the user's connection comes from. When the connection comes from a policy with its own connection, every model setting, including the model list, comes from that same policy. The intern therefore sees the visualization policy's list, and Tomasz has to edit the list there to change it.

For users whose connection doesn't come from such a policy, each model setting comes from the highest-ranked policy that sets it, or else from the organization-wide settings. The organization-wide **Disabled models** list applies either way.